A Claude API agent sometimes has to stop offering a tool, or start offering one, after a conversation has begun. Editing the tool set directly breaks replayed `thinking` blocks on preserved-thinking models like Claude Mythos 5.2, because the check compares the tools sent now with those behind each block. The safe approach leaves the entry in the `tools` array and expresses the change in append-only form: `tool_removal` withdraws a tool and `tool_addition` adds one.